**Swapping out the opening `status: "running"` block**

With async tools on the Claude Messages API, the opening `status: "running"` block is the application's immediate answer to a slow call. It is replaced when Claude's response to it was left out of `messages` and the call then finishes. The final result stands alone in its place and keeps what identifies the work, such as the job ID.

Before:

```json
{ "type": "tool_result", "tool_use_id": "toolu_03", "status": "running", "content": "Export 41 started" }
```

After:

```json
{ "type": "tool_result", "tool_use_id": "toolu_03", "content": "Export 41: 9,200 rows written" }
```